Deleting a memory store that holds many memories in Claude Managed Agents (beta) removes those memories and their versions along with it, yet a subscribed webhook endpoint is told through one event rather than one for each memory. A handler shouldn't wait for per-memory notices or try to retrieve the store afterward, because nothing is left to retrieve. The signal to act on, and to regard as final, is `memory_store.deleted`.